`read:members` lets an Enterprise Admin API key read a Claude Enterprise organization's invites. It covers the list, `GET /v1/organizations/invites`, and the lookup by ID, `GET /v1/organizations/invites/{invite_id}`. The Anthropic Python SDK exposes them as `list`, whose result is iterated with a `for` loop, and `retrieve`:

```python
client = anthropic.Anthropic()

for invite in client.organization.invites.list(limit=20):
    print(f"{invite.id}: {invite.email} ({invite.status})")

invite = client.organization.invites.retrieve("invite_01QrStUvWxYzAbCdEfGhIj")
```